A computer science student, Mateo, is building a club tool that will talk to Zoom. His code needs a Client ID and Secret, and he does not know where on Zoom's side to register the project or get them.

The Quick Start in the zoom-general skill covers this path. That skill is the shared platform reference in the partner-built Zoom plugin for Claude, in the GitHub repository anthropics/knowledge-work-plugins. It creates a Zoom app in five steps:

1. Go to marketplace.zoom.us.
2. Click **Develop** → **Build App**.
3. Select an app type.
4. Configure OAuth and scopes.
5. Copy the credentials into your application.

For step 3, the skill points to `references/app-types.md`, a decision guide for app types, and `references/scopes.md` is its OAuth scopes reference. Mateo should also check that his Zoom account is Pro, Business or Enterprise, since the skill lists that as a prerequisite.